**I thought model compatibility and an unchanged history were the only things that mattered for reusing Claude's thinking blocks. Can the status of the originating account matter too?**

It can. The Claude API can drop thinking blocks that come from an account that isn't in good standing.

This is one of the account conditions in preserved thinking, the feature that determines whether supported Claude models can use a thinking block from an earlier turn. Another condition is that blocks from certain models, including Claude Sonnet 5.5 and Claude Haiku 5.5, work only in the account that produced them or a linked one. The response's `input_transformations` field lists thinking blocks that the API dropped or let through.